**Full admin rights, still unreadable**

To collect sample conversations for a quality review, a developer on a trivia-quiz generator grants herself full administrative rights on the company's bucket and downloads a few objects. They remain unreadable, and no permission change will alter that.

The workspace uses Enterprise Frontier Safeguards (EFS, in beta), and those objects are Sealed Safety Data: prompts, responses, and model reasoning encrypted in Anthropic's format. They exist for automated safety monitoring, and a customer's team can't read them even in storage it owns.

For her review, the right category is the Transcript, a copy of a prompt and response that Anthropic writes in a form her team can read. The workspace setting **Safety Case and Transcript storage** determines which bucket receives Transcripts. It's optional on Claude Platform and required on Claude Platform on AWS and Claude Models on Google Cloud (Anthropic managed).